# Reference: templates used by the legal-clinic draft skill

The draft skill belongs to the legal-clinic plugin in Anthropic's claude-for-legal repository on GitHub. It builds first drafts of law school clinic documents from practice-area templates with jurisdiction-aware formatting. Its first step matches the request to the clinic's template set, and the skill lists this common set by practice area.

| Practice area | Documents |
|---|---|
| Immigration | I-589 asylum application narrative, client declaration, motion to change venue, motion to continue, FOIA request, country conditions summary |
| Housing | Eviction answer, demand letter (repairs/deposit), motion to stay execution, discovery requests |
| Family | Protective order petition, custody declaration, motion to modify, financial affidavit |
| Consumer | Debt validation letter, FDCPA demand letter, answer to collection complaint, motion to vacate default |
| General litigation | Motion template, notice of appearance, certificate of service |

**Documents outside the set.** For a request that matches no template, the skill gives Claude this wording: "The clinic's templates don't include [X]. I can attempt a draft from general principles, but flag this heavily — it hasn't been tuned for your practice area or jurisdiction. Better to ask [Professor] if there's an existing template."

**Status of any draft.** A match with a template does not make the output final work product. The skill describes every draft as a starting point, which the student must analyze and revise and which the professor reviews before anything goes anywhere.